Account switching on the Linked billing approval page lets a person correct a wrong sign-in during approval. Linked billing is a Claude API beta in which a customer approves having their Claude organization pay for a developer's app's usage. The page displays the Claude account that is currently signed in, so someone who arrived with a personal account instead of a work account can see that and switch. A person who is already signed in may also be asked by the page to sign in again.